A startup's outside lawyer is checking a statement of work (SOW) for a contract developer and worries that clauses which look fine alone may contradict one another. The ip-clause-review skill, in the ip-legal plugin of Anthropic's anthropics/claude-for-legal repository, gives Claude instructions that cover this worry and two related ones. First, when the agreement is an employment, consulting, SOW or work-for-hire document, Claude is to run the assignment gap check first, examining the language by which the company should receive the counterparty's IP in work product. Her SOW meets that condition. Second, Claude is to check cross-clause consistency, not just go clause by clause, and the memo has a place for consistency flags. Third, Claude is to note jurisdiction implications: moral rights, work-for-hire, implied license and patent indemnity. She runs `/ip-legal:ip-clause-review` with the SOW to start the review.